The logo for Hana's Git helper is finished, and she wants it to travel with the tool when teammates install it in Claude Desktop. She also wonders whether she could have shipped last week without any artwork.

Her tool is packaged as an MCP Bundle (`.mcpb`), the zip archive that holds a local MCP server and its `manifest.json`. An icon in such a bundle is optional, so last week's build would have been fine, but adding one is recommended. It takes two steps. She places the image in the bundle root under the name `icon.png`, and she references it in `manifest.json`. If she prefers to keep artwork in its own folder or under another name, a custom path is also allowed, as long as she specifies that path. Hana then runs `mcpb pack` again to produce an updated `.mcpb` file.